**Trigger phrases for value-creation-plan?**

The `value-creation-plan` skill, part of the private-equity plugin in Anthropic's anthropics/financial-services repository, lists six trigger phrases in its description: "value creation plan", "100-day plan", "post-close plan", "EBITDA bridge", "operating plan" and "value creation levers". A trigger is wording in a request that signals the skill applies. Asking for a "100-day plan" for a newly acquired company would match the list, and so would asking for an "EBITDA bridge", meaning the walk from current to target EBITDA. The skill itself structures post-acquisition plans that map revenue, cost and operational levers to that bridge.